# How to Build a Trip in Tineo with Claude

Tineo is a travel-planning service with a plugin in the Claude marketplace. These steps cover finding plans and recording them in a Tineo itinerary.

**1. Have an account.** The plugin requires a Tineo account.

**2. Choose how each plan enters Tineo.** There are four routes:
- Add the plan directly.
- Forward a booking confirmation.
- Connect a supported email account.
- Tell Claude or the Tineo assistant what to add or change.

**3. Search for what is still missing.** With Tineo connected, Claude can search flights, hotels, Airbnb stays, restaurants and things to do. It can also find details across your trips and travel documents.

**4. Ask Claude to record the plan.** Claude can create trips, add or edit itinerary items, invite travel companions and assign travelers to individual plans.

**5. Handle reservations separately.** A change updates your Tineo itinerary and nothing else. It does not book, cancel or change a reservation with a travel provider, and it does not charge your card.

**Tool names you may see.** A tool is a named action that the plugin offers Claude. Besides its flight and friend tools, Tineo lists `assistant_airbnb_search_trip`, `assistant_airbnb_search_user`, `audit_travel_documents`, `batch_segment_create`, `diagnose_failed_import`, `generate_packing_list`, `get_day_of_travel_brief`, `get_travel_stats`, `affiliate_program_catalog`, `discover` and `fetch`.